**Q: I just generated a Claude API key. Where does it go so that both my SDK code and the `ant` CLI see it?**

Put it in the `ANTHROPIC_API_KEY` environment variable:

```bash
export ANTHROPIC_API_KEY="sk-ant-..."
```

The Claude SDK reads that variable automatically, and the `ant` CLI does the same, so one `export` serves both when you work with Claude Managed Agents (beta) on the Claude API. Its scope is limited: the command sets the key for the shell session where you ran it. A shell that you open later won't have the key from that command. Setting it for every new shell, or setting it on Windows, is a separate configuration that the CLI's authentication options cover.